Priya tunes machine-learning jobs on a lab workstation that she reaches from her laptop through an SSH session in the Claude Code Desktop app, which is a session in which Claude Code works on a remote machine. One morning the session greets her with `Claude no longer has the earlier messages`, and she wonders what she has to click before she can work again.

She has two ways forward, and both lead to the same place. She can select **Start fresh**, or she can type her next message and send it, which also starts fresh. Since the message tells her that Claude no longer has the earlier conversation, Priya writes her next request so that it stands on its own, naming the training script and the parameter that she wants changed.